A missing feedback button in the Claude app is normal for anyone on a Team or Enterprise plan. Those members should take suggestions to their Anthropic Contact or to the admin of their organization. People on Free, Pro, Max, or Ultra plans do have the button and use it directly. These are the two ways to pass along feedback about Claude Cowork, which carries out multi-step tasks on your behalf.